An engineering manager merged the change that made her team's review policy binding, then noticed that older pull requests still looked ready to go. A developer wants to queue his before lunch.

She should ask him to hold it. With Claude Approvals, the GitHub check that reports who still has to approve, deleting `mode: observe` from the policy file doesn't immediately refresh every result. An open pull request can hold on to a check that GitHub counts as passing until Approvals is rerun on it. Open pull requests therefore stay out of the merge queue until someone has commented `@claude approvals rerun` on them, five minutes after the merge.

Skipping some has a cost side too. Approvals later evaluates some of the pull requests that weren't rerun, and that can start runs billed to the organization's usage credits.